**When does an agent loop with the advisor tool keep iterating, and when should it quit?**

It continues on two stop reasons. On `pause_turn`, a server tool is pending, so append the assistant content and re-send with the same advisor tool and beta header. On `tool_use`, run your client tools and return their results. Anything else, such as `end_turn` or a `max_tokens` stop that needs handling, exits. Anthropic's Python example for the advisor tool (beta) caps the loop at `MAX_TURNS = 10`, and each iteration handles the response this way:

```python
messages.append({"role": "assistant", "content": response.content})
if response.stop_reason == "pause_turn":
    continue
if response.stop_reason != "tool_use":
    break
```

If the request enables Resumable Messages (beta), continue a `pause_turn` response with its resumption token, since a continuation without one can return a 400 error.